**Q: Porting `completions.create` to `messages.create` in the `anthropic` Python SDK. Equivalent of `max_tokens_to_sample`? Do stop sequences get renamed too?**

One is renamed and the other isn't. The Text Completions argument `max_tokens_to_sample=` is spelled `max_tokens=` on `client.messages.create()`. The `stop_sequences=` argument carries over to the Messages API under the same name, so you can copy it across untouched.

```python
message = client.messages.create(
    model="claude-opus-5-6",
    max_tokens=256,          # was max_tokens_to_sample=256
    stop_sequences=["END"],  # same name as before
    messages=[{"role": "user", "content": "Why is the sky blue?"}],
)
```

The port is required on SDK 1.x, which no longer includes `client.completions.create()`.